**Moving a Managed Agents integration from streaming to webhooks. Copy the `match` cases over and done?**

Check every name before you copy it. In Claude Managed Agents (beta), webhook event types form their own set, separate from the types on the session event stream, and some of the names differ. The idle event is one example: the stream calls it `session.status_idle`, while webhooks call it `session.status_idled`, with a trailing "d". A webhook handler that carries over the case `"session.status_idle"` from stream code is comparing against the wrong string. Go through the webhook event types one at a time and write the handler against those names.